`id_token_signing_alg_values_supported` and `subject_types_supported` each list two values in the discovery document for signing in with Claude (beta), yet a single app deals with only one value from each. The first field lists `ES256` and `RS256`, and an app's ID tokens use one of those algorithms. The second lists `public` and `pairwise`, and the `sub` claim that an app receives is always the pairwise kind.